"Why do AI models hallucinate?", "What is sycophancy in AI models?", and "Why does bias exist in AI models?" are three explainers in Claude Academy's AI Fluency collection. The first covers what AI researchers mean by hallucination, why it may occur, and tactics to spot it in conversations. The second explains what researchers mean by sycophancy, when it is more likely to show up, and tactics to steer AI towards truth. The third describes what bias is, why it may occur, and tactics to spot it.